The hosts below are the extra ones to allow through a firewall so that packages can be installed on your own compute (a server, lab machine, or cluster) for Claude Science (beta):

```
pypi.org
files.pythonhosted.org
conda.anaconda.org
cran.r-project.org
github.com
*.githubusercontent.com
```

They come in addition to outbound HTTPS to `api.anthropic.com`, `platform.claude.com`, `claude.ai`, and `downloads.claude.ai`. Connect over SSH instead if the firewall can't allow these sites.